Before quoting any figure that an AI tool hands him, a business editor asks where the number came from. A reporter on his desk wants to pull market data into Claude, and the editor's first question is who actually supplies it.

For viaNexus, the financial data marketplace behind the viaNexus vAST listing in the Claude marketplace, the company gives an answer. viaNexus says its data is sourced directly from over 30 institutional data partners. It names six of them: EIU, MT Newswires, Aiera, BMLL, ExtractAlpha and IndexOne. One of the six is tied to a specific kind of data, as the global macroeconomic indicators are described as EIU indicators. The count of partners and the statement that sourcing is direct are viaNexus's own claims, so the editor can record them as the company's description of its supply.